**Price Target & Recommendation in the initiating-coverage report**

Price Target & Recommendation is part of the report structure in Task 5 of the initiating-coverage skill, from Anthropic's anthropics/financial-services repository. It gives a final rating chosen from BUY, OUTPERFORM, HOLD, UNDERPERFORM or SELL, and a price target expressed with its upside from the current price. The time horizon is 12 months. It lists 3-5 key catalysts with specific timeframes and 3-5 key risks to the price target, each with its impact quantified. The repository's README says such outputs are drafts staged for human sign-off and are not investment advice.